**Q: I tried rolling my code back in Claude Code and it told me it couldn't restore a few files because the backup is missing or they can't be written. How do I get those files back to how they were?**

Recover them outside Claude Code's own backups. The message is `Couldn't restore N files: the backup is missing or the file can't be written`, where `N` is the number of files that failed. It names two possible causes: Claude Code has no backup for the file, or the file isn't writable.

The fix has two steps, in this order:

1. Make the files that failed writable.
2. Restore those files from version control.